Once per-case scores and transcripts exist for a Claude app eval, an agent might be tempted to write its own HTML page listing them. The Claude API skill rules that out: what gets handed to the user comes from a script in `shared/evals/report/`, either the full builder or the lite builder. If the user asks for something that report lacks, such as a chart or a dashboard, it is built as an extra page beside the report and never replaces it. This is how the `/claude-api build-eval` workflow defines its deliverable.